**Questions and answers: the Microsoft Foundry agent workshop at Code with Claude San Francisco**

*Which Code with Claude session paired Claude with Microsoft Foundry?*
The San Francisco session titled "Build AI agents using Claude in Microsoft Foundry" did so.

*What format did it take?*
Anthropic's listing on claude.com called it a "hands-on workshop."

*What were attendees expected to have at the end?*
They were to finish with a working agent and leave with running code. The listing added that each would also get a cupcake "to prove it."

*What part did Microsoft Foundry play?*
Participants provisioned Claude there, meaning that they set it up for use. This was the first of the three activities that the listing named.

*Where did Claude Code come in?*
Attendees used Claude Code for the second activity, which was to connect the Claude they had provisioned in Microsoft Foundry to an MCP (Model Context Protocol) server. The workshop description specified "a real MCP server."

*How did the pieces fit together?*
Microsoft Foundry was where Claude was provisioned, the MCP server was what it was connected to, and Claude Code was the means of connecting them. Building the agent was the third and last activity listed.